Escape-room designers use a puzzle-checking tool to see whether a riddle chain is solvable. The tool has a side panel titled "Complete reasoning transcript," and the developer is filling it from Claude Sonnet 4 responses with extended thinking turned on.

The panel title overstated what the response contained. As of May 22, 2025, the default behavior of extended thinking in Claude 4 models, the family launched that day with Claude Opus 4 and Claude Sonnet 4, was to return a summary of Claude's full thinking process. The full thinking was also returned, but encrypted, in the `signature` field of the `thinking` block output. The developer could show the summary to designers and rename the panel "Reasoning summary." The `signature` value held encrypted content, so it had no place in the panel as readable text.